"Updated" is a field on each entry in Claude's Active sessions list, which covers the devices and browsers logged in to an account. It shows when the session was last used or modified by a policy change, so the time does not always reflect use. In the updated Settings layout, the same field is labeled "Last active."